A crossword app streams hints from `claude-haiku-4-5-20251001` and quits reading as soon as the solver fills in the word. The developer simply stops pulling events, keeps the stream open, and moves on to the next clue.

That habit is a pitfall with the SDK helper for message threads, the beta feature (header `message-threads-2026-08-12`) that keeps a conversation on the server. The helper records a response when the stream reaches the `message_stop` event, so the normal pattern is to read to the end. A stream that is dropped early has to be ended, so that the thread is free for the next turn.

Python code ends it by leaving the `with` block:

```python
with thread.stream(...) as stream:
    for event in stream:
        if word_solved():
            break
# the block has been left, so the thread is free
```

TypeScript code either leaves the loop or calls `abort()`.